Queuing requests, spreading them out over time, and moving work to a different model are all ways to cope when the Claude API is under high demand. For the model change, Haiku is a candidate because it is often less loaded. These measures complement retrying with exponential backoff, and they target the 529 status, error type `overloaded_error`.